Complaints about a broken checkout button keep reaching a support lead at a meal-delivery startup, and she cannot tell whether they share a cause or have reached the engineers. Her team handles customer messages in Intercom.

Anthropic's May 1, 2025 announcement of Claude's Integrations, a way to connect apps and tools to Claude, covered this case. With Intercom connected, a user can chat with Claude to identify patterns and debug using Intercom's conversation history and user attributes, managing the workflow from user feedback to bug resolution in one conversation. The announcement also noted that Fin, Intercom's AI agent, had become a client of the Model Context Protocol (MCP), an open standard connecting AI apps to tools and data. Fin can take actions like filing bugs in Linear when users report issues.